"Entry point" names the piece of a Claude app that an eval is built around: the function, endpoint or script that accepts a user input and returns the output that matters for the feature being measured. Locating it is an early step in building the eval. The builder reads enough of it to learn five things: the model, the provider being called, the system prompt, the tools, and the form of the output. That form may be text, JSON, a tool trajectory or a file.